**Bringing the sign-up offer back for an existing user**

Removing a connector from Claude and adding it once more restores the sign-up offer for someone who already had the connector and had completed sign-in to your product. Other states suppress the offer too: your server was added as a custom connector, or the button says **Re-authorize** or **Reconnect**, as it can after a connection fails. In each of these cases the beta **Continue with Claude** dialog box doesn't appear.